**Showing that an allowed mod got past a Claude Code policy**

Who answers a tool call tells you whether a mod loaded. In a `claude-code/testing` TypeScript test of a policy mod (a mod in `prependPlugins` that can refuse others), give the stub standing in for Claude Code one reply and the second mod a different one. A mod the policy admits intercepts the call ahead of the stub. In the example, that second mod is `reader`, passed through `{ plugins: [reader] }`, whose `tool.call` hook returns `{ result: 'reader answered' }`.

```typescript
on('tool.call', () => ({ result: 'claude code answered' }))
const out = await $.tool.call({ tool: 'Bash', command: 'ls' })
// reader's reply, not the stub's
expect(out).toEqual({ result: 'reader answered' })
```